**What goes away with a deleted Plugin**

The Delete Plugin endpoint of the Claude API's Plugins API, `DELETE /v1/organizations/plugins/{plugin_id}`, has side effects that depend on who owns the Plugin. If the organization owns it, the Plugin's installation settings are deleted along with it. If a member owns it, the Plugin's shares are withdrawn and the owner no longer has the Plugin. Either way the deletion is permanent. The endpoint is offered to Claude Enterprise organizations only.